**Q: I enabled some skills and plugins on claude.ai, and now they show up in my Claude Code terminal too. That's intentional, right?**

It is. Claude Code 2.1.275 added syncing of the skills and plugins enabled on your claude.ai account to terminal sessions signed in with that account. Each kind has its own opt-out:

```
syncClaudeAiSkills: false
syncClaudeAiPlugins: false
```

Be careful when changing the synced copies. A change to a file in the synced account-skills folder is not saved to your account. As of the same version, the Write and Edit tool results for files in that folder say so, and they explain how to save the change.